Charting daily Claude usage from oldest to newest with the beta Usage and Cost Analytics API takes three settings: a `time_bucket_width` such as `1d`, then `order_by=time`, then `order=asc`. Without `order=asc`, the time series arrives newest bucket first. Expect missing days in the response, because an empty bucket is omitted instead of appearing as a row. Outside of time ordering, rows come back ranked largest first by whatever `order_by` names.